Three tools appear on the Claude marketplace page of the Korean law plugin that Law&Company built:

```
ask_superlawyer
ask_with_matter
list_matters
```

Two of the names begin with `ask_` and the third begins with `list_`. The plugin that offers them is SuperLawyer, whose MCP server answers questions on Korean statutes and case law, supports analysis of case documents and lists the cases in a user's workspace.